On her laptop, a podcast ad-placement developer's script works. Inside the agent's sandbox, the same script with the same key gets a 403, and she starts filing a report about broken authentication.

The agent is built on Claude Managed Agents, which is in beta and uses this beta header value:

```
managed-agents-2026-04-01
```

Managed Agents comes with Claude API restrictions on calls made by code in a `limited` cloud sandbox. These restrictions can reject a call with a 400 or 403 although its API key is valid, so a working key does not rule them out.

She should read the message first. Text such as `Requests sent from a sandbox with restricted network access are not allowed to use this endpoint.` or `Access restricted by network policy. Contact IT Administrator.` marks a restriction, and the fix is moving that call out of the sandbox.